A live sports-commentary service asks Claude for quick play summaries and sends its requests with `speed: "fast"`, the setting for fast mode. After the team adds an automatic backup model for refused requests, ordinary calls keep working, but the handover to the backup model fails.

The backup comes from client-side fallback, a beta SDK middleware for the Claude Messages API. When a model refuses, the middleware sends the original request to the next model in the list. The retry keeps `speed: "fast"`, and it can fail when the fallback model lacks fast mode.

The team should check each model in its fallback list for fast mode support. Where a fallback model lacks it, the `speed: "fast"` setting needs to be removed from the retry. Anthropic's guide "Fallback with fast mode" shows how to remove it.